Verisk XactRestore is a plugin listed in the Claude marketplace under the tagline "Natural-language estimating for XactRestore". It connects Claude to XactRestore, a Verisk product. The plugin is meant for restoration and remodeling professionals, who use it to build an estimate and then refine it by describing the work that needs to be done.